Twenty-one tools appear in the tool list of one Claude Marketplace plugin aimed at go-to-market teams. For channels, that list has `create_channel`, `get_channel`, `list_channels` and `update_channel`. On the agent side it has `list_agents`, `get_agent_config`, `create_agent_folder` and `propose_instruction_edit`. Those two groups account for eight of the 21, and the plugin that offers them is Spara.